The path given to `--hold-idle-file` on a Claude Code self-hosted runner (v2.1.311 or later; public beta on Team and Enterprise plans) must be a regular file in a local directory, such as `/var/lib/claude-hold`. Touching that file from the host keeps idle sessions from being released. Create the directory with mode `755` and make its owner a user other than the runner's, such as `root`. Because the runner and its sessions share one OS user, check that this user can't write to the directory or to its parent directories.